**Restricting which machines Desktop SSH sessions reach**

Out of the box, an SSH session in Claude Desktop may connect to any host, unless a third-party provider is in use, in which case SSH sessions start out disabled. An organization can narrow the reachable hosts by listing hostname patterns in managed settings, or shut SSH sessions off by giving an empty list. The Claude Code CLI doesn't consult this list, since it is read by the Desktop app alone. The managed key is `sshHostAllowlist`.